Embedding `DocumentPreviewControl` in a WPF window, or producing a quick preview with `PrintHelper`, are examples of when to use one particular skill in Dx Reporting, the DevExpress XtraReports plugin for Claude. The skill deals with DevExpress WPF Reporting and supports projects on .NET as well as .NET Framework. It goes by the name `devexpress-reports-wpf`.